The Filevine API Connector has the Filevine API as its underlying interface. Through it, Claude can perform Filevine API operations, with two conditions stated in the Claude marketplace listing. The operations are the supported ones, and they are carried out "while respecting the permissions and access available to the connected user."